Sometimes a harness would rather not wait for Claude to ask for a file that others can edit. It may write the exchange itself once the next user message is in place: an `assistant` message calling a file-reading tool that is already declared, then immediately a `user` message returning the text. Nothing in that exchange is removed afterward, and a changed file produces a fresh exchange under a new `id`. The alternative is asking Claude to read the file, without quoting it. The appended blocks are `tool_use` and `tool_result`, matched through `tool_use_id`.

```
version 1: tool_use id = A, tool_result tool_use_id = A
version 2: tool_use id = B, tool_result tool_use_id = B
```